The **Claude can’t read your saved key** banner can return in Claude Desktop on third-party (3P) after a user enters an API key again while the operating system's secure storage isn't available. The app saves that key unencrypted and uses it after a restart. At the next launch where secure storage is available, the app encrypts the key. A later launch without secure storage then can't decrypt it and shows the banner again.